"Wins reporting" is the regular communication of AI successes that Anthropic's Enterprise AI Transformation Guide recommends for keeping results visible as an organization scales. Monthly executive updates should highlight breakthrough applications, adoption metrics trending in the right direction, and ROI (return on investment) calculations that justify continued investment. Internal channels such as Slack channels, newsletters and all-hands segments should let employees see peers achieving results. The guide's reasoning is that social proof drives adoption faster than top-down mandates.